Reading what Claude reasoned about requires asking for it on the newer Claude API models. Sonnet 5+, Opus 4.7+, Mythos 5/5.1/5.2 and Fable 5/5.1/5.2 omit the display of thinking by default, so a Go debugging view that shows the reasoning would have only empty strings. The opt-in in the Anthropic Go SDK is the summarized value of `Display` on `anthropic.ThinkingConfigAdaptiveParam`.

```go
adaptive := anthropic.ThinkingConfigAdaptiveParam{
    Display: anthropic.ThinkingConfigAdaptiveDisplaySummarized,
}
// inside anthropic.MessageNewParams:
Thinking: anthropic.ThinkingConfigParamUnion{OfAdaptive: &adaptive},
```